A small or medium business owner who wants one page showing the whole business, plus the single item most worth acting on today, can get it from a skill in Anthropic's small-business plugin. The page draws on live data from each connected tool and merges it into one scannable, cross-functional brief. That skill is called business-pulse, and its files sit in the anthropics/knowledge-work-plugins repository on GitHub.